# Worked example: who pays when a member without a Claude account DMs Claude Tag

Priya is a full member of a company's Slack workspace and has never connected a Claude account. She opens a one-to-one DM with Claude Tag and asks a question. Whether Claude answers on the company's bill depends on five checks, all of which must pass.

| Check | State in this example |
| :- | :- |
| The workspace is paired to the Claude organization | Yes |
| The toggle that restricts who can use Claude is off (default) | Off |
| **Allow direct messages** is on (default) | On |
| Claude is on for the workspace | **Enable Claude Tag in this workspace** is on |
| The sender is a full member, not a Slack guest | Yes |

The fourth check can also pass through the **Slack** page: **Respond in all channels** is on and the workspace follows it, or the single **Respond in channels** switch is on where the page shows that instead.

Claude answers, and the paired organization's usage balance is charged. This first billed DM starts Priya's limited time, which runs once per member. Her use of Claude in channels bills the same way, under the same restriction toggle.

Changing one input changes the result:

- **Priya is a guest.** Claude doesn't act on the DM, and nothing bills.
- **An Owner turns off Allow direct messages.** Claude is reachable only in channels, group DMs stop too, and no DM from a member without an account bills.
- **The workspace follows the Slack page and Respond in all channels is turned off.** Priya's DM fails the fourth check. Her colleague Tom, who has connected a Claude account, is unaffected, because that switch doesn't touch DMs from connected members.